Retrying is allowed when a chat deletion through the Claude API fails because the deletion of the chat's remote sessions went unconfirmed. Nothing about the chat has changed at that point, and the request can be sent once more. A client recognizes this situation by a 503 status paired with the error code `chat_delete_remote_sessions_unconfirmed` in the response from the Delete chat compliance endpoint, `DELETE /v1/compliance/apps/chats/{claude_chat_id}`.